The origin of a Claude Tag Slack channel's reply mode, which governs how Claude takes part in the channel, depends on whether the channel stores one. If it does, the channel is the level reported. If it stores none and `include_inherited=true` is in use, which gives the settings that apply in the channel, the level reported is `default`. The Anthropic Terraform provider exposes this as the read-only `sources.reply_mode` on the `anthropic_beta_claude_tag_slack_channel` resource.